Devon maintains his company's help site and is planning to reorganize it. After the previous reshuffle, many links between articles broke because they had been written as complete web addresses. He wants a linking habit that holds up better this time.

The `/kb-article` skill, which drafts knowledge base articles as part of the customer-support plugin in Anthropic's knowledge-work-plugins repository, recommends relative links within the knowledge base. A relative link points to another article by its location within the same site, while an absolute URL spells out the full address. The skill's stated reason is that relative links "survive restructuring better than absolute URLs."

For Devon, this means writing links from one article to another in relative form and converting the existing absolute ones before he moves things around. The recommendation concerns links inside the knowledge base.